A brand strategist worried that adding AI agents would force her client to drop the promise its customers already knew. monday.com kept its own. The last of the five lessons its team shared in Anthropic's August 20, 2026 article is "Build on what already works." The company has always described itself as the place where people team up to drive business outcomes, and its agent-first rebuild, in which people and agents share the work, extends that promise to a new kind of team member. According to monday.com's team, people still come to monday to achieve their goals. What differs is that some of the team members working alongside them are now agents. The strategist drafted her client's message the same way, starting from the existing promise.